**Filtering `effective.list` to one member and period**

Two filters narrow `client.beta.organization.spend_limits.effective.list` to a single Claude Enterprise member's monthly cap: `user_ids` and `period`. Both take lists in the Python SDK, even when each holds one value. The effective cap is the spend limit that currently applies to the member.

```python
client = anthropic.Anthropic()

effective_limits = client.beta.organization.spend_limits.effective.list(
    user_ids=["user_01AbCdEfGh"], period=["monthly"]
)
```

When a cap is raised temporarily for an incident through the Spend Limits API, this read runs first so that the value can be recorded for the rollback.